**Autocomplete shows `update` under `apps.projects.tags`, but how do I discover what to pass as the first argument?**

You bring it yourself. That argument is a claude.ai project ID, and the project tag endpoints of the Admin API (beta, for eligible Claude Enterprise organizations) don't list projects.

How you obtain the ID depends on the kind of project. For a project in the new projects experience, the ID starts with `chan_` and can be copied from the project's claude.ai URL, after `/project/` and before any question mark.

A classic project is less direct. Its ID starts with `claude_proj_`, and the ID in its URL is a different one, so don't copy from the browser. Get it from a CSV export in claude.ai, the Analytics API, or the Compliance API.